**Where the Anthropic API key goes in the .NET MCP client**

Before a C# chatbot can send queries to Claude, it needs an Anthropic API key from the Claude Console and a place to read it from. QuickstartClient, the Model Context Protocol (MCP) example client for .NET 10.0 or higher, keeps that value in .NET user secrets. Setup has two steps: initialize user secrets, then set an entry named `ANTHROPIC_API_KEY` to the key.

```bash
# Step 1: initialize
dotnet user-secrets init
# Step 2: store the key
dotnet user-secrets set "ANTHROPIC_API_KEY" "<your key here>"
```